**Limiting Claude to approved network locations**

Administrators sometimes want an extra layer of security in which members reach Claude only from network locations that the organization has approved. On a Claude Enterprise plan, and only on that plan, they can decide which IP addresses are permitted to access Claude through the organization. The name of this control is IP allowlisting. It doesn't extend to artifacts that have been shared with people outside the organization.